**Who starts it, who checks it, who tidies up? Four features that act without a prompt from you**

Several Claude Managed Agents features take over a job that a developer might otherwise do by hand. They are easiest to remember by the job each one takes.

*Starting sessions.* A scheduled deployment runs an agent on a cron schedule. The agent starts its sessions by itself, which suits recurring work such as a Monday summary of open tickets.

*Coordinating many agents.* Dynamic workflows belong to multiagent orchestration, the feature that lets a session's agent hand work to other agents. A dynamic workflow is a program, and its author is the agent. The program runs many agents in the background and combines their results.

*Judging the result.* An outcome is a target result for a session, paired with a rubric. The checking is done by a separate grader, which measures the agent's work against the rubric until the target is met.

*Reorganizing memory.* A memory store is a collection of text documents that an agent reads and writes so that information persists across sessions. A Dreams job takes two inputs, a memory store and the transcripts of past sessions, and its output is a new, reorganized memory store.

| Job | Feature | What does it |
| :-- | :-- | :-- |
| Begin recurring work | Scheduled deployment | The agent, on a cron schedule |
| Fan out and merge | Dynamic workflow | A program the agent writes |
| Check against a target | Outcome | A separate grader with a rubric |
| Reorganize stored notes | Dreams | A job that writes a new store |